**Design note: who sees what when an organization moves Claude Design work to Claude**

"Move everything" lets an owner of a Team or Enterprise organization move everyone's standalone Claude Design work into Claude, but it doesn't give that owner a view of all of it. Neither the standalone version nor the move results show everyone's projects and who owns them. Work the owner can't open is listed as "Private," and project rows carry no owner name.

Moving and downloading therefore reach different sets of work. The move includes private projects. Downloads leave out other people's private projects, and "Download everything," reached from "Download" on the standalone home page, covers the files of projects the user owns, without chats or comments. The way to reach everyone is to ask each person to check their own projects before the site closes on December 14, 2026.

Visibility after the move depends on the Organization-wide sharing setting at the time the move runs. If it's off, only the owner and the people added by name have access. If it's on, a published design system that isn't private can arrive shared with the whole organization. The Published column, shown in list view on the standalone Design systems tab, helps identify these in advance. Organizations with the HIPAA-ready configuration are the exception: their projects arrive private to the owner, and they download projects one at a time.

Because the move can't be undone, owners should review sharing, roles, and the Design systems setting beforehand and tell people it's coming. All moved standalone copies become read-only, private ones too, and nobody else can move several projects at once during the run.